Suppose an application takes a photo of a restaurant menu, describes the dishes in another language and calls a tool along the way. That application relies on image input, text output, multilingual capability and tool use, and all current models from Anthropic's Claude family provide them. A developer building it can choose among the four latest releases: Claude Haiku 5.5, Claude Sonnet 5.6, Claude Opus 5.6 or Claude Fable 5.2.